# Code Review: Attaching a Claude Tag Bundle to a Whole Workspace

A pull request uses the Python SDK and the Claude Tag API (beta, Claude Enterprise organizations only) to attach a Bundle, a named set of access for Claude, to a Slack workspace.

```python
client = anthropic.Anthropic()

target = client.beta.organization.claude_tag.bundles.targets.create(
    "capp_011CZkZjLP1cWxj5EtMmdgbq",
    target={
        "type": "slack_workspace",
        "slack_workspace_id": "slws_011CZkZnWa7xPc3uJfZe5LgT",
    },
)
```

**The request shape is right.** A workspace target has the type `slack_workspace` and a `slack_workspace_id`. That ID begins with `slws_` and comes from List Slack Workspaces.

**Confirm the intended reach.** This attachment extends to the workspace's channels, including the public ones. Whoever is a member of a channel can use its Bundles through Claude. If this Bundle is sensitive, please drop the workspace target and attach it only to private channels.

**Keep the returned ID.** The call returns the Bundle target, the object that represents this attachment, and the code never stores `target.id`. Bundle target IDs start with `btgt_`. A later detach needs that ID together with the Bundle's `capp_` ID, so save the pair.

**Expect an effect on work in progress.** Once the request succeeds, Claude Tag notifies running sessions in the workspace that their access changed. The same notification follows a channel attachment, for sessions in that channel.

**A rerun returns what already exists.** If this job attaches the Bundle to the same workspace again, the API responds with the existing Bundle target.